Shopping by Supraise lets Claude shop across major US retailers, but nothing is bought inside Claude. The user always reviews the purchase and pays on supraise.com. After that payment, Supraise places the order with the retailer. The sequence therefore runs from finding the product in the Claude chat, to review and payment at supraise.com, to Supraise's order from the store.